**Rebuilding an incident timeline with a ready-made skill**

After an outage, someone has to go through the incident channel and work out what happened in which order. Claude Cowork has a prebuilt workflow organized for that walk-through, and the same workflow also handles triaging the incident, communicating about it, and drafting the postmortem. It ships with the Engineering plugin under the name `/incident-response`.